**Human confirmation in the browser use tool**

The browser use tool (`browser_toolset_20260801`) lets Claude take actions on live webpages, and some of them should wait for a person. A human should confirm consequential actions and anything that requires affirmative consent: purchasing, modifying accounts, messaging and accepting terms. The confirmation check belongs in the executor, the application code that runs Claude's tool calls. It should happen before each call, because a single turn from Claude can carry several calls.